**How to add a user-messaging tool to an agent that uses async tools**

This guide applies to applications on the Claude Messages API that answer slow custom tools with a `"running"` result and send the real result afterward (async tools). Such applications also declare the wait tool, which Claude calls when it can only wait for a result. Follow these steps if your users need to see what Claude says about one call while another call is still in progress.

1. **Define the tool.** Create a custom tool that passes a message to the user. `send_to_user` is a suitable name, and the same design works across models. You need it because Claude may report on a finished call and then go straight to `wait` for an unfinished one, and text in front of a tool call isn't sure to reach you as a `text` block.
2. **Declare it at the start.** Put the tool in `tools` on the first request of the conversation, as you do with the wait tool entry.
3. **Give two instructions in the system prompt.** Tell Claude to use the tool for these reports on calls. Also tell it to answer in ordinary text whenever no call is running.
4. **Leave room in the context window.** Because the wait tool is in `tools`, the API might attach a short paragraph to your system prompt. It isn't counted as input tokens, but it does take up part of the context window. You don't author it or read it.

One possible wording for step 3:

```text
When you report on a tool call while another call is still running, send the report with send_to_user. When no call is running, reply in ordinary text.
```